A supplier has sent back a revised agreement, and Grace, a finance analyst, needs to know whether it fixes the problems flagged last month. She had been scrolling up through Slack, copying old findings into a note to compare by eye.

Claude Tag can run the new review and the comparison in one request, posted in the channel where the earlier review happened:

```text
@Claude review the updated vendor agreement against the checklist, then compare with what the review in this channel found last month and post what changed.
```

The words "last month" are important. Claude looks back by listing the channel's earlier sessions and reading them, so the timeframe should be named in the message. Grace gets the changes in the thread and can see which flagged items the revision addressed.